The usage limit on claude.ai, in both Chat and Cowork, is measured in tokens. A token is a small unit of text that Claude processes. Every kind of work Claude performs is counted this way and draws from the limit, including reading the prompt, processing files, thinking and writing the response.